**The Write tool in Claude Code 2.1.359**

Write is the Claude Code tool that Claude uses to create files. Claude Code 2.1.359, released January 5, 2027, improved it so that Claude checks whether a file already exists before creating one. Before that release, Claude could replace an existing file without a word. Run `claude --version` to see which version of Claude Code is installed.